**Why no hook overrides Claude Code's HIPAA checks**

For an organization under HIPAA, Claude Code holds mods (plugins built on a hooks module) and settings hooks to what an administrator blocked or denied. Another hook cannot answer over that check or carry on past it, and the reason is ordering. The first place in the `prepend` tier belongs to the mod doing the check, and both `sec-default` and the entries of `prependPlugins` come behind it. The mod holding that first place is `hipaa-default`.